Treat `outcome_evaluation_start_id` as a value to test before use. On a `span.outcome_evaluation_end` event in Claude Managed Agents (beta) it normally holds an event ID such as `sevt_01def...`. If the outcome (a rubric-graded task) was interrupted before evaluation started, it holds an empty string. In this Python example, `event` is the end event as a dictionary and `starts` maps IDs to saved start events:

```python
start_id = event["outcome_evaluation_start_id"]
start = starts[start_id] if start_id != "" else None
```

The check keeps the empty string from being used as a lookup key.